`mongodb-connection` is a skill in the MongoDB Atlas (Managed MCP) plugin from the Claude marketplace. Its job is to optimize how a MongoDB client's connection is configured, and its description names three aspects of that configuration: pools, timeouts, and patterns. The skill is not tied to one programming language, since it applies to any supported driver language.